The `_request_id` property identifies a Claude API request and belongs in any report about that request to Anthropic. The Anthropic TypeScript SDK fills it from the `request-id` response header on the object that most methods return, `client.messages.create()` among them. Read it at the top level: nested objects lack it, and so do messages built from a stream.

```typescript
const message = await client.messages.create({
  max_tokens: 1024,
  messages: [{ role: "user", content: "Hello, Claude" }],
  model: "claude-opus-5-6"
});
console.log(message._request_id); // req_018EeWyXxfu5pfWkrYcMdjWG
```